# Decision guide: which QuickDesign path should Claude suggest?

The quickdesign skill, published in the anthropics/claude-plugins-community repository, gives Claude rules for pointing a user to one of two QuickDesign interfaces. The CLI path is the locally installed `quickdesign` command. The MCP path is QuickDesign's remote Model Context Protocol server, which a client connects to through OAuth.

**Is the user clearly in Claude Code with the CLI installed?** Stay on the CLI. The skill says not to push MCP in this case, since the CLI is faster and richer. It covers all 25 tools, against the 10 that Phase 1 of the MCP server ships.

**Does the user give one of these signals?** Then MCP is likely the right pointer.

- They are using claude.ai, the web or a browser.
- They don't want to install anything, or they are away from their dev machine.
- They are in Claude Desktop and want to avoid config files. Desktop's GUI connector uses the same OAuth flow.
- They ask about brand research, cost lookup or generation but aren't running a terminal.
- They ask, "Can I do this from ChatGPT?" The skill's reference says MCP works there too, noting that most MCP-aware clients support OAuth.

**Is a claude.ai user asking for an image or a video?** The skill has Claude confirm what they want, explain that generation is currently CLI-only until Phase 2 of the MCP rollout, and offer three alternatives. The user can open a Claude Code session if they have it, wait for Phase 2, or install the CLI and run it locally:

```bash
npm install -g @quickdesign/cli
quickdesign init
```